**Q: I've never used QuickBooks. Someone told me I can create my company while setting up the Claude plugin. True?**

True. People who are new to QuickBooks can create their company during setup of the Intuit QuickBooks Plugin for Claude, the plugin that brings QuickBooks Online bookkeeping and accounting work into Claude. You also connect your bank. After those two steps, according to the plugin's listing in the Claude marketplace, "Intuit QuickBooks starts categorizing and analyzing your transactions right away."